In a backyard weather-station project, Claude's file requests end up in the "unknown tool" branch. The developer's Python router compares incoming calls with `text_editor_20250728`, the string remembered from the setup code.

Two separate strings define Claude's text editor tool in a Messages API request. With the Anthropic Python SDK:

```python
response = client.messages.create(
    model="claude-opus-5-6",
    max_tokens=1024,
    tools=[{"type": "text_editor_20250728", "name": "str_replace_based_edit_tool"}],
    messages=[{"role": "user", "content": "Fix the typo in station_notes.txt."}],
)
```

The `type` value, `text_editor_20250728`, identifies the tool version in the definition. The `name` value, `str_replace_based_edit_tool`, is what Claude's `tool_use` blocks carry in their own `name` field, and those blocks have `"type": "tool_use"`. The router should therefore match on `str_replace_based_edit_tool` and then read `command` from the block's `input`.